**Catching off-screen clicks and keeping a record**

To stop an off-screen click from executing, test the `coordinate` of each `left_click` from Claude's computer use tool against the display bounds first. In Python the check looks like this:

```python
x, y = params["coordinate"]
if not (0 <= x < display_width and 0 <= y < display_height):
    return False, "Coordinates out of bounds"
```

Those lines belong in a pre-execution function such as `validate_action`. To debug problems afterward, you need a record of what was requested and what happened, so pass every action's type, parameters and result to a logger such as `log_action`, which calls `logging.info`.